When a customer of a tax preparation helper switches from personal to business questions, the app rewrites its system prompt with new guidance. Finance asks what each switch costs in a long session.

Sending the guidance as a mid-conversation system message keeps the prompt cache readable, whereas editing the system prompt forces a full rewrite. Anthropic's October 2026 test priced the prompt side of one request at list prices on a cached 101,000-token conversation with the 5-minute cache:

| Model | System prompt edit | System message |
| --- | --- | --- |
| Claude Fable 5.1 | $1.26 | $0.026 |
| Claude Opus 5.5 | $0.50 | $0.020 |
| Claude Sonnet 5.5 | $0.25 | $0.010 |

The added text was 25 tokens. The edit carries a second risk: when a request sends an earlier thinking block back, the Claude API can answer it with a 400 error on these models.